**Hash tiles as the basis for client-side proofs**

Hash tiles are the primary interface of the Access Transparency transparency log (beta), and the proof endpoints exist as a convenience. From tiles, a tlog-tiles client can compute inclusion proofs and consistency proofs itself, provided it supports ECDSA note keys. A generic client needs a thin wrapper that adds the `x-api-key` and `anthropic-version` headers. When the key is a parent-organization key, the wrapper also passes the `organization_id` parameter.